Understanding how Claude has been adopted and planning investment are the two uses Anthropic names for its team-level reports in Claude Enterprise. Judging how an individual performs is not an intended use, and neither is making employment decisions. The feature that carries this guidance is smart reports, in which Claude reads a sample of a team's transcripts to show what the team gets done and what it costs.